# Code review: an `.mcp.json` headed for the Claude plugin directory

A plugin declares its MCP servers this way before validation in the developer portal:

```json
{
  "mcpServers": {
    "notes": { "command": "npm", "args": ["run", "start"] },
    "search": { "type": "http", "url": "http://example.com/mcp" }
  }
}
```

**`notes` starts through a package-manager script.** Launching a local server with `npm run` or through a shell holds the plugin for a reviewer as **MCP server command wasn’t read**. Run a file from the plugin with plain arguments. Spell its path in full from `${CLAUDE_PLUGIN_ROOT}`, the variable Claude Code sets to the plugin's installation directory; a second variable, command substitution, wildcard or inline program such as `python3 -c` blocks with **Command path can’t be followed**.

**`search` uses the wrong scheme.** That blocks with **MCP server URL is not https**. A remote server takes a `type` of `http`, `sse` or `ws`, and its `url` is an absolute `https://` or `wss://` address, a `${user_config.KEY}` reference, or `""` if the plugin has no fixed endpoint.

```json
{
  "mcpServers": {
    "notes": { "command": "node", "args": ["${CLAUDE_PLUGIN_ROOT}/server.js"] },
    "search": { "type": "http", "url": "https://example.com/mcp" }
  }
}
```

**Notes for later edits:**

- Invalid JSON blocks with **.mcp.json can’t be parsed**, and an entry that doesn't match the MCP schema blocks too.
- If `search` needs a token, a real one in its headers blocks with **Secret in MCP headers**, and real credentials in any other file, docs and examples included, also block. Request it through a `userConfig` entry in `plugin.json` marked `sensitive: true`, then write `${user_config.KEY}`.
- Keep the `command` and `args` or `url` forms. A `.mcpb` or `.dxt` bundle is held (**Bundled MCP server not inspected**), and one fetched from a URL blocks.